Tomás builds software for a chain of fitness studios. Instructors already schedule their live classes as Zoom meetings, and he wants members to watch those classes in a player styled to match the studio's site. Zoom offers more than one toolkit for video, and he is unsure which to pick.

The `zoom-meeting-sdk-web` skill in the partner-built Zoom plugin has a hard routing rule for this case. It tells Claude to send a request for a custom video user interface for a Zoom meeting in a web app to Meeting SDK Web Component View, not Video SDK. The exception is a user who is explicitly building a non-meeting session product. The distinction is what sits behind the interface: Component View puts a custom UI on a real Zoom meeting, while Video SDK Web puts one on a non-meeting video session product. Tomás's classes are real meetings, so he starts with `component-view/SKILL.md`.